`client.beta.messages.create` is the Python SDK method used to stream a Claude API response with server-side fallback, the beta feature that retries a refused request on another model in the same call. Pass `fallbacks="default"`, the beta value and `stream=True`, then loop over the events that the call returns.

```python
client = anthropic.Anthropic()

stream = client.beta.messages.create(
    model="claude-opus-5-6",
    max_tokens=1024,
    fallbacks="default",
    messages=[
        {
            "role": "user",
            "content": "How do I prevent buffer overflows in C?",
        },
    ],
    betas=["server-side-fallback-2026-07-01"],
    stream=True,
)

for event in stream:
    print(event.type)
```